Claude Mythos Preview and Claude Haiku 4.5 are both absent from the threshold compaction model lists of Claude Models on Google Cloud (Google managed), Microsoft Foundry (hosted on Anthropic) and Microsoft Foundry (hosted on Azure). Threshold compaction is the beta that automatically summarizes older context at a token threshold, offered on these three platforms through the Messages API. Claude Haiku 5.5, by contrast, appears on all three lists.